If a Python project on a 0.x release of the Claude SDK, or any other older release, wants typed support for dynamic workflows in Claude Managed Agents (beta), the fix is an SDK upgrade. Earlier releases lack the types for the `workflow_run.*` events and for this block, which enables the feature:

```python
multiagent={"type": "multiagent_20261001", "workflows": {"type": "enabled"}},
```

The upgrade target for Python is version 1.13.0 or anything newer.